While sorting a month of failure logs for a used-car listing writer, an engineer finds one line unlike the others. It came from the Claude API with HTTP status 403, and she wants to know which part of the system refused the call:

```text
Access to this model requires an access grant your request does not have.
```

This wording identifies a rare kind of 403 `permission_error`. The request passed the API's access check, and the model server then denied it. The exact message lets her separate these events from other 403s, such as an operation the workspace is not allowed to perform or a region restriction. Her log classifier can match on the string and mark it as not retryable, like every 403. To follow up, she checks the organization's access and workspace settings in the Console.